To add system context while a Claude Managed Agents session waits on a custom tool result or a tool confirmation, put the tool result event first and the `system.message` after it, both in one request. A lone `system.message` is rejected until the pending tool events are resolved, and so is one paired with a `user.message`. The pairing is allowed with async tools, where `system.message` may come after `user.message` in that request. This ordering rule applies while the session is idle with `stop_reason: requires_action`.